Accepting a set of terms is part of giving your end customers zero data retention (ZDR) on two of the cloud platforms that offer Claude. The platforms are Claude Models on Google Cloud (Anthropic managed) and Claude Platform on AWS, and the agreement is titled **Platform Zero Data Retention terms**. You are the party who accepts it, and the place to do so on both platforms is the Verification Portal.